# How the Long-Horizon Coding Agent Demo handles failure

The Long-Horizon Coding Agent Demo (`anthropics/riv2025-long-horizon-coding-agent-demo`) is an archived Anthropic repository built for AWS re:Invent 2025. Its autonomous agent runs in an AWS Bedrock AgentCore container and builds full-stack applications from GitHub issues. The repository's onboarding guide describes three ways that errors are handled.

**Failures of outside services.** Most AWS and GitHub operations are wrapped in try/except with fallback behavior, and the outcome depends on which operation failed. When CloudWatch metrics fail, the container keeps running. When the fetch of the GitHub token fails, the container exits with an error.

**Terminal conditions.** The agent detects certain error conditions by matching strings in tool output. The function `_detect_completion_signal()` in `claude_code.py` treats three phrases as terminal conditions:

- "prompt is too long"
- "JSON buffer size"
- "image size error"

**Refused actions.** Security hooks are checks in `src/security.py` that can deny an action the agent attempts. A hook that denies something does so through `_deny_response()`, which returns a structured dict. The Claude SDK presents that dict to the agent as an error message, which lets the agent try a different approach. One case is test verification: if the agent tries to mark a test as passing in `tests.json` without having read the screenshot, the hook returns a deny response with an explanation.

The three mechanisms therefore end differently. A service failure is either tolerated or fatal to the container, a matched string counts as terminal, and a hook denial leaves the agent free to try again another way.